An interior design app on Google Cloud Vertex AI has clients who return to one conversation for weeks. Its developer also maintains hand-written glue code between Claude and an MCP server that holds the fabric catalogue.

Two Claude Platform features are candidates: Message threads for the ongoing conversations and the MCP connector for the catalogue server. Their availability is identical. Both are in beta on the Claude API, Claude Platform on AWS and Microsoft Foundry, and neither is supported on Vertex AI or Amazon Bedrock. Adopting either one means leaving Vertex AI for one of the three supporting platforms.

Message threads use this beta value:

```
message-threads-2026-08-12
```

One detail narrows the choice. Using server-side `fallbacks` together with a thread is documented for the Claude API only, so a design that combines the two belongs on the first-party Claude API.